**Authorizing a single sign-on organization for Claude Code cloud sessions**

To clear a single sign-on block on Claude's GitHub access, work in this order. Begin on GitHub by signing in to the organization with single sign-on. Next, open the Connectors page in Claude on the web at https://claude.ai/customize/connectors, disconnect GitHub and reconnect it. When GitHub prompts you, click Authorize beside your organization. Finally, repeat the Claude Code command that starts the cloud session. This sequence answers the Claude Code message that begins "Your GitHub organization requires single sign-on".